**Q: What fields do I get back for each environment from `anthropic_beta_environments`?**

Nine, all read-only. In the Anthropic Terraform provider (public beta), the `anthropic_beta_environments` data source returns a list called `items`, and every entry has the attributes `id`, `name`, `description`, `metadata`, `scope`, `config`, `created_at`, `updated_at` and `archived_at`.

The first four identify and describe the environment. `scope` gives its visibility, either "organization" or "account". `config` is a nested attribute holding the environment configuration, which is either Anthropic Cloud or self-hosted. The last three are RFC 3339 timestamps for when the environment was created, last updated and archived.